Every morning, Amara opens a long queue of messages at the language school where she leads the support team. Some are routine questions already answered in the school's help articles, some must go to a particular colleague, and some need a person's judgment. She would also like to know which problems keep coming back.

The Claude marketplace listing for the Chatway customer support plugin says users can use AI for four tasks that match these needs. The first is answering questions from their knowledge base, meaning their own collection of help content. The second is triaging and assigning conversations, which means sorting them and giving each to someone. The third is handing off to human agents, which suits the messages that need a person. The fourth is analyzing support trends, which bears on Amara's question about recurring problems.